Having a Business Associate Agreement (BAA) does not mean every Claude workspace can accept protected health information (PHI). One offering sits outside the BAA and is not a HIPAA-eligible service, even though it provides Zero Data Retention with customer-owned storage. That offering is Enterprise Frontier Safeguards (EFS), which is in beta. Do not send PHI to any workspace where EFS is in use.